A team lead has submitted several jobs of her own, oversees what her staff have asked for on different projects, and has one item waiting for her sign-off. All of these are work requests in the Epiq Access platform. The Epiq Access plugin, listed on the Claude marketplace, supports three kinds of work request management, and its listing gives a sample prompt for each. Tracking the requests she submitted herself takes "Show me my open work requests." Monitoring requests across projects takes "Show my team's work requests." For viewing, approving and rejecting requests, the example is "Approve request 12345," which names the request by its number. So the plugin's listed uses include acting on a request as well as looking it up. The listing says the same Epiq Access permissions and controls apply.